**Q: If a tech worked commercial jobs but never mentions rooftop units, Claude should reasonably assume they've done them, right?**

No. When a resume doesn't address a criterion, the hiring-screener skill in Anthropic's small-business plugin tells Claude to mark it with a dash and not to infer. Its fair-screening reference cites "Probably has rooftop experience since they worked commercial" as the kind of guess that lets bias in, in both directions. The skill does ask Claude to read past presentation, which is a different matter. "Fixed AC units at stores" and "Managed HVAC asset lifecycle across a retail portfolio" may describe the same job, so Claude is told to score the work itself and not the polish of the wording.